**What is Otto Travel? I saw it in the Claude marketplace and couldn't tell what it's for.**

Otto Travel is a plugin for planning, booking and managing business travel. It is listed in the Claude marketplace at claude.com/marketplace/plugins/otto-travel, under the tagline "Plan, book, and manage business travel". Its listing says it lets you "Book business flights and hotels right inside Claude", meaning that you arrange a work trip by talking to Claude. The listing carries an "Add to Claude" button for adding the plugin, and it names the tools the plugin provides, among them `search_flights`, `book_flight`, `search_hotels` and `book_hotel`.